**Q: I want to mount a third-party GitHub repo into a Claude Managed Agents session. The agent is read-only on files, so it's just data, isn't it?**

Not entirely. In Claude Managed Agents (beta), an agent that has the `read` tool loads skills from the `.claude/skills` directory of a mounted GitHub repository and treats them as agent instructions. No review step sits between that directory and the agent.

Whoever can write to the repository can therefore supply instructions to your agent, and the concern applies whatever other tools the agent holds. Having `read` is what triggers the loading, so a read-only file setup doesn't avoid it. Mount a repository only if you trust it, and regard files in a repository that outsiders can write as untrusted input.